Comparing public competitor channels on YouTube and viewing a single video's retention curve are two tasks that one Claude plugin handles. The competitor comparison covers the public channels that the user follows. Windsor.ai makes the plugin, and the Claude marketplace lists it as Windsor.ai for YouTube & Video.